In a language-school chatbot's back end, any failed token renewal freezes that school's account until someone looks at it. Many of those freezes are needless. The schools use Linked billing (Claude Platform OAuth, beta), and Anthropic's Python refresh sample separates the refusals of a first request into two kinds. It has already saved `held`, a copy of the stored `tokens` marked `on_hold=True`.

```python
if error_body(response).get("error") == "invalid_grant":  # parsed JSON body
    save_tokens(connection_id, replace(held, hold_reason="invalid_grant"))
    raise hold_error(connection_id, "The refresh returned invalid_grant.")
if response.status_code != 200:
    save_tokens(connection_id, tokens)  # takes the hold off
    response.raise_for_status()
```

With `invalid_grant`, the hold stays and `hold_error()` builds a `RefreshOnHoldError`: stop sending that token. Before relinking, check for a suspended customer organization or a cause on your side. Other `4xx` responses such as `429`, and a `503` refusal (`retry-after` plus `"type": "error"`), keep the refresh token, so the hold comes off. Waiting and resending is the caller's job.